Kwame has rebuilt the checkout of an online store and wants to show the product manager how it now flows. His usual method is a stack of still images with arrows drawn on them, which never conveys the sequence.

With Claude Code connected to his browser through the Claude in Chrome extension (`claude --chrome`), Claude can perform the steps and record them as a shareable GIF:

```text
Record a GIF showing how to complete the checkout flow, from adding
an item to the cart through to the confirmation page.
```

Claude captures the interaction sequence and saves it as a GIF file. On logged-in pages the recording can include account details, so Kwame reviews it before it goes outside his team. In plan mode, a permission prompt normally appears before Claude records a GIF. The integration needs a Pro, Max, Ultra, Team, or Enterprise plan and a `/login` sign-in.